**Q: Do I need to keep two different models around, a thorough one for hard requests and a fast one for easy requests?**

Not necessarily. Claude Platform has an effort parameter that controls how many tokens Claude spends when it responds, so one model can cover both kinds of request. Raise the effort level and the model spends more tokens in exchange for more capability. Lower it and the model gives up some capability, and responses come back faster and cost less. The trade-off is response thoroughness against token efficiency, made with a single model. In the Messages API you choose the level per request with `output_config.effort`. It applies only to models that support effort, such as Claude Opus 5.6 and Claude Sonnet 5.6.